An HR operations lead wants to adopt software that ranks job applicants automatically. She has asked legal for a privacy check and assumes that one assessment will cover everything.

The use-case-triage skill of the privacy-legal plugin, in Anthropic's claude-for-legal repository, has an AI governance handoff for cases like this. It applies when an activity involves an AI system making or influencing decisions about individuals. The skill has Claude say that an AI impact assessment is likely required in addition to a PIA (Privacy Impact Assessment), and point to a command from a different plugin:

```
/ai-governance-legal:aia-generation [activity]
```

The AI impact assessment is meant to run in parallel with the PIA because, in the skill's words, "they're not substitutes." The wording is "likely required," and the triage output remains a draft for an attorney to review.